**The two data-generation prompt templates**

The Claude Cookbook notebook "Generate synthetic test data for your prompt template" (August 16, 2024) defines two prompt templates for generating data. Both take a user-submitted template containing variables, the `{{double-braced}}` placeholders, and ask Claude to construct values that fill them. One is formatted on the assumption that the user has already provided example variable values, and the other makes no such assumption.